**Q: We're comparing models for a big legacy migration and I keep staring at leaderboards. How did LG CNS go about choosing Claude?**

LG CNS tested multiple models itself and started from the position that public benchmarks are useful only as a reference point. The criterion that mattered most to the team was task completion, meaning whether the model finishes what it was asked to do.

According to Anthropic's case study, the LG CNS team evaluated four things:

- planning capability
- to-do sequencing
- tool-calling behavior
- what happened after an error, specifically whether the model found an alternative path or stalled

LG CNS, LG Group's IT services arm, selected Claude after this testing and built its Build Factory modernization service around Claude Code.